A small team built a help widget for a web hosting company on Claude Haiku 5.5. When the model declines a customer's question, they want the question passed to another model automatically, and they are hunting for a switch that makes the server do it.

Claude Haiku 5.5 (`claude-haiku-5-5`) has no server-side fallback, meaning the Claude API will not hand its declined requests to a different model. The team has to write the retry in their own code: look for `stop_reason: "refusal"` on the response, then send the same request to a second model such as `claude-sonnet-5-5`.

Two situations call for a hand-written retry. One is this team's case, a model that lacks server-side fallback. The other is a need for custom logic around the retry that the application itself should control.